**What is the `fallback-credit-2026-07-01` header for?**

*I inherited a service that calls the Claude API and sends this beta everywhere. Nobody left a comment explaining it.*

That header enables fallback credit, a beta feature of Claude Platform. It deals with double cache billing. When one model refuses a request and your service retries it on a different model, fallback credit lets that retry go through without paying to cache the conversation a second time. The refusal can include a credit token, and the retry presents the token within 5 minutes. Not every refusal has one. If the token is `null`, the most common cause is that the request read nothing from the cache. A redeemed token credits only the part that the first model read from its cache.